In a coding-interview practice site, the startup loader and the chat handler each keep their own copy of the mentor instructions, and the copies have drifted apart. The developer wants a layout in which preloading and answering use identical text.

With the Anthropic Python SDK, two functions can share one `SYSTEM_PROMPT` list whose text block carries the prompt caching marker. `prewarm_cache()` sets `max_tokens=0`, which writes the cache without generating output. `respond()` makes the same call with `max_tokens=1024` and the user's text.

```python
import anthropic

client = anthropic.Anthropic()

SYSTEM_PROMPT = [{
    "type": "text",
    "text": "...long mentor instructions",
    "cache_control": {"type": "ephemeral"},
}]

def prewarm_cache() -> None:
    client.messages.create(
        model="claude-opus-5-6",
        max_tokens=0,
        system=SYSTEM_PROMPT,
        messages=[{"role": "user", "content": "warmup"}],
    )

def respond(user_message: str) -> anthropic.types.Message:
    return client.messages.create(
        model="claude-opus-5-6",
        max_tokens=1024,
        system=SYSTEM_PROMPT,
        messages=[{"role": "user", "content": user_message}],
    )

prewarm_cache()
response = respond("How do I implement a binary search tree?")
for block in response.content:
    if block.type == "text":
        print(block.text)
```

The default cache lasts 5 minutes, so `prewarm_cache()` must run again at least that often to keep it warm.